Reading a brand discovery report for her nonprofit, a communications manager sees that old and informal material was given more credit than usual because no official guide turned up. Her board chair asks her to justify that.

The source-ranking reference of the discover-brand skill, in Tribe AI's Brand Voice plugin for Claude Cowork, gives a rationale for each raised trust weight when no AUTHORITATIVE sources exist. For OPERATIONAL material, "Templates become primary explicit evidence". For CONVERSATIONAL material, "Transcripts are the best signal for how the brand actually communicates". For CONTEXTUAL material, "Design and competitive context more valuable without formal docs". For STALE material, "Even old docs matter more when nothing current exists". A trust weight is the multiplier applied to a document's score according to its category. These reasons hold only when official, approved brand documentation is absent; with a formal guide present, the default weights stay in place.